A team comparing two prompts for a support-ticket router on the Claude API sees prompt B score several points below prompt A. Reading the result rows, a developer finds that many of B's zeroes came from runs where the test harness crashed before any answer arrived.

This is a high-severity eval flaw: infrastructure errors scored as failures. An eval is the set of cases and grading used to compare systems, and here its score mixes broken plumbing with wrong answers. That is likely to make the numbers actively misleading, so the team could reject a good prompt for reasons unrelated to its quality.

In her audit report the developer puts this finding first, ahead of issues that only add noise, and cites the affected case IDs. She also offers a small fix: adding a `status` field to the result rows so that errors can be told apart from graded failures.